The maintainer of a code-review bot has been naming her Claude model with a plain string, and now she wants to set how much effort it puts into tricky pull requests. She looks for a separate setting next to the model name on her Claude Managed Agents agent, the stored configuration her sessions run from. The setting lives inside `model` itself, because that field accepts two forms. One is a bare model ID string:

```json
{"name": "Review bot", "model": "claude-opus-5-6"}
```

The other is an object shaped `{id, speed?, effort?, inference_geo?}`, where `id` carries the model ID and the three other keys are optional:

```json
{"name": "Review bot", "model": {"id": "claude-opus-5-6", "effort": "high"}}
```

`effort` sets the effort level, `speed` selects fast mode on a model that has it, and `inference_geo` pins the geography serving model requests on models that support pinning.